Building a self-service portal for his game studio, Kwame sketches a dropdown of storage locations for new team areas, plus an edit button for moving an area to another location later. He checks what the Claude API supports before coding it.

Neither control is needed. In Create Workspace (`POST /v1/organizations/workspaces`, part of the beta organization API), `data_residency.workspace_geo` is the geographic region for workspace data storage. Its only value is `"us"`, which is also the default when the field is omitted, and it is immutable once the Workspace has been created.

```json
{
  "name": "Narrative Tools",
  "data_residency": {"workspace_geo": "us"}
}
```

Kwame shows the location as fixed text. This field concerns storage; inference geos are set separately through `allowed_inference_geos` and `default_inference_geo`.